A plant with no recorded export folder gets one question per run about it from `data-consolidate` and `daily-production-report`, plus an export request specification where none exists. If the list of export files is absent too, the pair recognise files by their header signature and have the user confirm every one. More broadly, a missing live connector sends any skill down its file-only path, naming the file-sourced inputs, and a system with unreviewed options remains on exports, listed as "connector options not reviewed". These fallbacks are rows of the degradation map in the Claude for Manufacturing plugin.